**Two CI jobs: one deploys agents, the other manages service accounts. Which federation scope goes with each in Anthropic's Terraform provider?**

Match the scope to the resources. On the Claude API, the beta provider authenticates in pipelines through a Workload Identity Federation profile, selected with `ANTHROPIC_PROFILE`.

The job that deploys Managed Agents resources, such as `anthropic_beta_agent` or `anthropic_beta_environment`, uses a federation profile with the `workspace:developer` scope, which acts in one workspace.

The job that manages organization resources, such as `anthropic_service_account`, needs a federation rule with the `org:admin` scope. That rule has two conditions: only the Claude Console can create it, and the service account it targets must have `organization_role` set to `admin`.